An investment banker who needs a pitch book, a table of comparable companies (a comps table), or a confidential information memorandum (CIM) can have it built inside Excel and PowerPoint. The story being told and the valuation decisions remain with the banker, and Claude puts together the analysis and handles formatting. Anthropic presents this as the investment banking use of Claude for Financial Services.